# Handover memo: running our Inference hooks server

To the incoming on-call engineer: our AI security server returns allow or deny verdicts for Inference hooks, which Anthropic offers only to Claude Enterprise organizations. Four kinds of routine change can weaken it without raising an error in our code.

**Group renames.** Our rules match the `name` values in `actor.groups`. Once a group is renamed, the old rule no longer covers it. A second group given an existing name falls under that name's rule. Ask administrators to tell you about both.

**Proxy or framework swaps.** Recheck body limits each time. Transcripts arrive untruncated, usually under about 10 MB because of the model's context window, and the protocol permits 64 MiB. nginx `client_max_body_size` defaults to 1 MB and Express `express.json()` to 100 kB. A refused body is a webhook failure, and with **Allow the request** failure handling that prompt reaches the model uninspected.

**New text patterns.** Push back on patterns anchored to the start of a line or stretching across lines. The API can add short text for Claude, such as a header in a result or a prefix on each line of late async tool output, and those patterns can then miss. Prefer matches inside a line.

**Requests for per-device rules.** `source.client` is `"mobile"`, `"desktop"`, `"web"`, `"cli"`, `"ide"`, or `null`/absent when the app is unknown or none of these. A browser on a phone counts as `"web"`. In prompt and tool call frames the value normally reflects the app that sent the user's latest message, and in file frames the app that uploaded the file. Neither it nor `source.application` is a trust boundary: both can come from the app's own unverified report. Use them for routing, and never as the sole basis of a security-critical decision.